**Taking a break from Claude with unused resets**

Carlos teaches high school history and uses Claude Pro heavily during term. He intends to cancel for the summer and return in September. His account still shows a couple of unused chances to refresh his limits, and he plans to save them for the autumn grading rush.

Those are limit resets, and saving them across a break is a gamble. Anyone cancelling a Claude Pro, Max, or Ultra subscription should use unused limit resets before the plan ends, because Anthropic can't guarantee they'll be available after resubscribing. Carlos still has time to use them. His cancellation takes effect at the end of the current billing period, and his paid plan works until then. The safe approach is to spend the resets on end-of-term work during those remaining days.